**The `/v1/skills` endpoint**

`/v1/skills` is the endpoint through which skills are used on the Claude Developer Platform, Anthropic's API. A skill is a way to teach Claude a repeatable workflow. Anthropic named this endpoint in its December 18, 2025 announcement as the way for API users to get started with skills.

```
/v1/skills
```